A mobile developer starts Claude Code in her terminal and sees `Cloud gateway session expired — run /login to reconnect.` The session opens, but she is signed out.

Her client signs in through a Claude apps gateway, so it fetches its managed settings from the gateway. Such clients wait for the startup fetch whether or not `forceRemoteSettingsRefresh`, the fail-closed startup setting, is set.

A failed fetch has two outcomes. If the gateway answers an attended interactive launch with a `401` and the setting is off, the gateway has ended that sign-in. Claude Code prints the message above and opens the session signed out of the gateway until the user runs `/login`, which is her fix.

When the fetch fails in any other way, or in any other kind of launch except a `claude auth` subcommand, the client exits with an error.